**tres-data-collection-commit: offering the mode choice even when it is implied**

The tres-data-collection-commit skill, part of the TRES Finance plugin, includes a balance-refresh example in which the user asks, "Can you just pull balances for my Ethereum treasury wallets?" Although that wording already implies a collection mode, Claude in the scripted dialogue still presents both options and marks the one that matches:

```
What do you want to collect?
  1. Full data collection
  2. Balances only  ← fits "just pull balances"
```

The user then replies "Balances only," and the dialogue moves on to wallet selection.